**Three features of the Anthropic Java SDK blur together for me: the `putAdditional` methods, `JsonValue`, and `JsonMissing`. Are they alternative routes to the same result?**

No. Each one handles a different gap in the typed builders.

- **The parameter is undocumented:** call `putAdditionalHeader()`, `putAdditionalQueryParam()`, or `putAdditionalBodyProperty()` on a params builder such as the one for `MessageCreateParams`. For security reasons, give these methods trusted input data only.
- **The JSON body parameter is documented, but your value is undocumented or unsupported:** pass a `JsonValue`, the SDK's raw JSON type, to that parameter's builder method. On a Messages request, this fails for `model`, `maxTokens`, and a non-null `thinking`.
- **A required body parameter should be left out:** pass `JsonMissing.of()` to its builder method. Only some required parameters can be omitted this way.